Whether account reconciliations were complete and timely is the first question in a five-step SOX test of period-end close controls. Testing then covers approval and segregation of duties for journal entries, management's review of the financial statements, consolidation and elimination entries, and completion of the disclosure checklist. Claude provides these five steps as the Financial Close test template of the sox-testing skill, which is part of the finance plugin in Anthropic's knowledge-work-plugins GitHub repository. Qualified financial professionals should review the workpapers before they become audit documentation.